**Q: Deployed the Claude for Microsoft 365 add-in this morning and nobody sees it. Broken?**

Not necessarily. After you finish deployment in the Microsoft 365 Admin Center, the add-in can take up to 72 hours to appear for the users you assigned, and they may need to restart Excel, PowerPoint, Word, or Outlook to see it. Make sure that they look in the right place as well. In Excel, PowerPoint, and Word, it is under Tools, Add-ins on Mac and under Home, Add-ins on Windows. In Outlook, it appears in the message ribbon when an email is open.